In the email-agent demo from Anthropic's claude-agent-sdk-demos repository, listener scripts live in `agent/custom_scripts/listeners`, resolved against the process's current working directory with `join(process.cwd(), "agent/custom_scripts/listeners")`. A listener is a TypeScript file whose handler runs when an event such as a new email happens. Something has to read those files, index them by listener `id` in a `Map`, supply a context object and invoke the handlers. That role belongs to the `ListenersManager` class, whose code is in `ccsdk/listeners-manager.ts`.